An agency that builds chatbots for restaurants separates its clients into different workspaces. For a pizza chain, a developer has put the connection to the menu MCP server in that client's workspace rather than in the organization's default one, and she asks what else must change.

With MCP tunnels on Claude Platform (research preview) deployed through the Anthropic Helm chart using programmatic access, a non-default workspace calls for two extra steps.

First, she adds the federation rule's service account to that workspace. The Tunnels API authorizes requests against the service account's workspace memberships, which is why the rule alone is not enough.

Second, she names the workspace in `values.yaml`:

```yaml
api:
  wif:
    federationRuleId: "fdrl_..."
    organizationId: "00000000-0000-0000-0000-000000000000"
    workspaceId: "wrkspc_..."
```

A tunnel in the organization's default workspace leaves `api.wif.workspaceId` unset.